Lena wrote a small approval service that answers Claude Code's permission questions and sometimes hands back new rules to allow things in future. After upgrading, one of her returned rules seems to have no effect, while the others still work.

Her service is wired in through `--permission-prompt-tool`, and it returns the new rules in `updatedPermissions`. Claude Code 2.1.359 (January 5, 2027) changed how `updatedPermissions` is handled when it comes from hooks, from SDK hosts and from `--permission-prompt-tool`: an allow rule is skipped when it has no `ruleContent` and also carries unrecognized fields.

Both conditions describe her failing rule. It had no `ruleContent`, and she had attached a bookkeeping field of her own invention to it. Lena removes that extra field so the rule no longer matches the skip condition. Teammates who return allow rules from a hook or an SDK host check theirs for the same combination.